# Decision guide: which update type records a Claude Code setting change?

The Compliance API's `GET /v1/compliance/activities` endpoint reports organization setting changes inside `ClaudeOrganizationSettingsUpdated` activities. Each item in the activity's `updates` array has a `type` that identifies the setting. This guide goes from the Claude Code setting in question to the identifier to look for.

**A feature setting changed.** Routines are recorded as `"claude_code_routines_enabled"`, Workflows as `"claude_code_workflows_enabled"`, and fast mode as `"claude_code_fast_mode_enabled"`. In each case `current_value` and `previous_value` are booleans or null.

**Remote control changed.** Decide first which of two settings is meant. The remote control setting uses `"claude_code_remote_control_enabled"`, and the auto-enable default for remote control uses `"claude_code_remote_control_default_enabled"`. Both hold boolean-or-null values.

**A switch for environments, pools or compute changed.** Three boolean-or-null types apply, and their identifiers do not end in `_enabled`:

| Setting | `type` |
|---|---|
| Hide managed environments | `"claude_code_hide_managed_environments"` |
| Allow session pool moves | `"claude_code_allow_session_pool_moves"` |
| Disable Anthropic compute | `"claude_code_disable_anthropic_compute"` |

**A default worker setting changed.** The default worker environment is `"claude_code_default_worker_environment_id"`, and the default worker pool is `"claude_code_default_worker_pool_id"`. These two differ from everything above, because their values are optional strings or null and never booleans.

Pools appear twice in this guide, so the wording of the question matters. A change to the allow session pool moves setting yields a true, false or null value. A change to the default worker pool yields a string or null.